The account that produced a Claude Fable 5.2 thinking block determines where that block remains usable. The API drops Claude Fable 5.2 thinking blocks that came from another account, so the reasoning they hold doesn't reach the model. When replaying stored conversations, send each one through the account that generated it, or through an account linked to that one, and its reasoning is kept.